`examples/support-desk` is the worked example in Anthropic's single-agent-loop-kit repository on GitHub. It is a small multi-agent system that actually runs, and it exists so that people can try the kit on something. The system acts as a support desk for a company called Tamberwick Home. Everything about that company is made up. The kit around it is a starter kit for moving a router and its specialist subagents toward one agent loop, published as a reference implementation that is not maintained.